Managed Agents on Claude Platform handles compaction without being asked: the feature (beta) is always on. As a session's conversation history grows, it is compacted so that it fits the context window, and an `agent.thread_context_compacted` event is emitted for every compaction. The Messages API differs here, since its threshold compaction runs only after a request includes a `compact_20260112` edit.